**`continue_unthreaded` by language**

`continue_unthreaded` is a value for the `unsupported_request_behavior` option, chosen when the SDK thread helper for Claude's message threads (beta) is created. It makes the helper carry on without `thread` after a `thread_unsupported_request` error. A tool runner that creates its own thread has it set by default.

| Language | Option | Value |
| --- | --- | --- |
| Java | `unsupportedRequestBehavior` | `CONTINUE_UNTHREADED` |
| C# | `UnsupportedRequestBehavior` | `ContinueUnthreaded` |
| Go | `UnsupportedRequestBehavior` | `BetaMessageThreadUnsupportedRequestBehaviorContinueUnthreaded` |
| Ruby | `unsupported_request_behavior` | `:continue_unthreaded` |
| TypeScript, PHP | `unsupportedRequestBehavior` | `continue_unthreaded` |